**A feature I expected in the newest `anthropic` Python release isn't there, even though the install finished without errors. Should I file a bug?**

Check your environment first. When you've upgraded the Anthropic Python SDK to the latest version and the new features don't show up, the likely cause is that your Python environment is still using an older copy of the package. A successful install doesn't prove that the code you're running loads the new release.

Add this to the program that's missing the feature, and run it the way you normally do:

```python
import anthropic

print(anthropic.__version__)
```

An older number than the one you installed points to the environment as the thing to fix. The stale version is the likely explanation and not a certain one, so if the latest number prints, keep investigating.